**`GET /rest/api/content/search` (Confluence Cloud v1)**

`GET /rest/api/content/search` searches Confluence content: pages, blog posts, attachments and comments. Per the API reference in the confluence plugin of Anthropic's claude-tag-plugins repository, `cql` (a Confluence Query Language expression) is required, and the other parameters are `cqlcontext`, `expand`, `cursor` and `limit`. Further results are reached by following `_links.next`.

```
cqlcontext (JSON):     {"spaceKey","contentId","contentStatuses"}
useful expand values:  space, version, body.view, body.storage,
                       history, metadata.labels, ancestors, children.page
```